**Knowing whether automation is working**

"How will we know if this is any good, and will it get better?" A startup's chief technology officer asks this before approving agent-driven development. She wants measurement to come with the product.

Warp, a platform for building and running cloud software factories that is listed on the Claude Marketplace, includes such features. A software factory is a group of specialized agents orchestrated to automate engineering workflows. Warp's listing states: "Built-in evals, benchmarks, and self-improvement help teams automate development, measure performance, and continuously improve." Evals are evaluations of agents, and benchmarks let a team compare them.

So Warp names three built-in capabilities, which are evals, benchmarks and self-improvement, and three outcomes that it says they help with: automated development, measured performance and continuous improvement. Those match her two questions, although the claim is Warp's own.